Batch registration and batch poll creation for a Zoom sub account's user meetings sit under the same permission as the individual calls. Those are add, get, list, delete and update status for registrants, list and update for registration questions, and create, get, list, update and delete for polls. Getting, updating and deleting a meeting survey is included too. The Zoom plugin's reference in anthropics/knowledge-work-plugins assigns all of them to the classic OAuth scope `meeting:master`.